**Incident review: three surprises in the first week of compaction**

*Background.* A customer support bot on Claude Sonnet 5.5 adopted on-demand compaction, the Messages API beta (`compact-2026-09-04`) in which a request with the `compaction` parameter returns a signed summary block in place of a reply.

*Finding 1: the dashboard undercounted usage.* Our logger recorded the top-level `input_tokens` and `output_tokens`. On compaction responses both were zero, as expected when no reply is generated. The summarization calls were nonetheless billed and rate-limited like ordinary requests, each reported as the `compaction` entry in `usage.iterations`. The logger now sums across `usage.iterations`. We first suspected that resending the block caused repeat charges, but that adds no compaction cost.

*Finding 2: escalated chats lost their effort level.* On escalation, the bot sets a per-message effort level in a `role: "system"` message. Compaction summarized that message, and the level did not carry over. Until a later message sets a level, turns fall back to the top-level `output_config.effort`, or to the model's default if it is unset. We had set none, so these chats ran at the Claude Sonnet 5.5 default. The bot now restates the level in a `role: "system"` message placed right after the next new `user` turn and leaves it in the history.

*Finding 3: our staging check proved little.* It sent compaction requests to the token counting endpoint, which ignores `compaction`. The exception is async tools: if `messages` hold a `tool_result` block with `status: "running"`, a counting request that sets `compaction` returns a 400 error. This bot has no async tools.